**Syntax-colored source text and diffs in a Claude Code mod**

To display a program listing in the syntax colors that Claude Code itself uses, or to display a diff, a Claude Code mod draws the `Code` element and passes the text in `source`. The user's theme decides the colors. Users of the VS Code extension see something simpler, because that app draws `source` as plain text and leaves out the colors, the line numbers and the diff shading. In JavaScript, a one-line listing looks like this:

```javascript
Code({ language: 'javascript', source: "const name = 'mods'" })
```